Two log streams land in a game studio's monitoring stack: Azure Monitor entries for the studio's encryption key, and Anthropic's audit events for its dialogue generator on the Claude API. The developer tries to match them one to one, finds gaps, and wonders which stream to discard.

He should keep both, because they answer different questions. For an organization that uses customer-managed encryption keys (CMEK) together with Access Transparency, the Access Transparency feed is the per-access record. Each human view of covered content by Anthropic personnel appears there as an `anthropic_access` event in the Compliance API Activity Feed.

The key management service (KMS) log plays a separate part: it independently confirms patterns of key usage. Short-lived key caching means a single human read may have no distinct decryption entry, so a missing match between the streams is expected.